Claude for PowerPoint, available on Pro, Max, Team, and Enterprise plans, edits existing slides on request. The user selects a slide and tells Claude what to change, with a prompt such as "Simplify the text on this slide" or "Restructure the storyline across slides 4 to 7." The add-in makes the edits while preserving the formatting and the surrounding context, and it does not need to regenerate the entire deck.